**What tools does Claude actually get for handling posts through the Buffer plugin? I'm guessing it can change and remove posts as well as make new ones.**

That guess is correct. The plugin for Buffer, the social media scheduling tool listed in the Claude Marketplace, provides five tools named for posts: `create_post`, `edit_post`, `delete_post`, `get_post` and `list_posts`. Editing and deleting are covered by `edit_post` and `delete_post`, alongside the tools for creating, getting and listing posts. A sixth tool, `get_aggregated_post_metrics`, deals with post metrics.